The label "vendor agreement" does not guarantee that the company is the buyer. If the document is the company's own template, sent to a vendor under a reseller arrangement, the company is sales-side and the sales-side playbook applies. This possibility explains why the buying-or-selling check still applies in vendor-agreement-review, the skill in the anthropics/claude-for-legal Commercial Counsel plugin whose typical use is purchasing-side contracts from vendors that supply the company.